**Worked example: looking into a role with the Claude API's beta RBAC Roles endpoints**

Suppose a developer is building an internal page that shows an organization's RBAC Roles, where RBAC refers to role-based access control. The page needs an index of roles and a detail view for each one. The Claude API's beta organization endpoints supply each part.

For the index, the developer calls List RBAC Roles, which lists the roles in the organization:

```
GET /v1/organizations/rbac_roles
```

When a colleague opens the detail view for one role, the page needs that role alone. Get RBAC Role retrieves an RBAC Role by ID, so the developer substitutes the role's ID for `{rbac_role_id}`:

```
GET /v1/organizations/rbac_roles/{rbac_role_id}
```

The detail view should also show what the role grants. A separate endpoint, List RBAC Role Permissions, exists for that purpose, and the developer reaches it by appending `/permissions` to the single-role path:

```
GET /v1/organizations/rbac_roles/{rbac_role_id}/permissions
```

While modeling types for the page, the developer meets `BetaRBACRoleSource` in the beta RBAC Roles reference, where it is defined like this:

```
BetaRBACRoleSource = BetaRBACRoleSourceBuiltIn or BetaRBACRoleSourceCustom
```

The definition is a union of two types. A `BetaRBACRoleSource` value is either a `BetaRBACRoleSourceBuiltIn` or a `BetaRBACRoleSourceCustom`, so any code the developer writes to handle that type has those two cases to cover.